Producing videos and images straight from Bash, with no API keys, polling or storage upload to manage, is what the `quickdesign` CLI offers a Claude session. The tool does this by wrapping the models that QuickDesign hosts, namely Seedance 2.0 R2V/I2V, Kling, Sora 2, Nano Banana, GPT Image and video upscale. Claude learns to plan and carry out such generation from the `quickdesign` skill, which lives in the anthropics/claude-plugins-community repository on GitHub.